As an image source for Claude vision, the Files API follows an "upload once, reference many times" pattern. The upload returns an identifier called a `file_id`, and later messages cite that identifier in place of resending base64 data. It suits two cases: images that will be used repeatedly, and situations where encoding overhead is unwanted. Amazon Bedrock and Claude Models on Google Cloud (Google managed) do not accept it as an image source, because they take base64 only.